"The effort-to-reward ratio has shifted significantly." That assessment concerns Claude Code's effect on engineering work at Bubble, a no-code AI app development platform, where the gain was "less about things we couldn't do and more about things that weren't worth attempting before." Both remarks come from Zoe Lapomme, an Engineering Manager at Bubble.